**Trying to swap the token on a repo mounted in Claude Managed Agents, and the call wants a `resource_id`. I never saved one. Where do I find it?**

Call `resources.list()`. It returns the `id` of the session's `github_repository` resource, the entry that mounted your repo. The same `id` also comes back when the session is created, so you can store it at that point next time.

Note that this value identifies the resource, and the session ID is passed separately. With both in hand, rotate the GitHub Personal Access Token in the TypeScript SDK with `client.beta.sessions.resources.update(resource_id, {session_id, authorization_token})`. The rotation works on a running session.